Priyanka maintains a ticket-tagging script written in mid-2024. The original author has left, and she wonders why the script calls Claude 3 Haiku. A code comment says only "needs to feel instant."

That comment matches how the model was ranked at the time. Latency is the delay between sending a request and getting the response. In the evaluation of the Claude Cookbook guide on retrieval augmented generation, published July 2, 2024 during the Claude 3 era, Claude 3 Haiku was identified as the Claude model with the fastest comparative latency. Both the reference answer and the generated answer in that run named it.

A developer who put response speed first had a clear reason to pick Claude 3 Haiku then. The ranking describes the Claude models of that period, so Priyanka reads it as the background to her predecessor's choice.